"Why does the typing effect skip?" asks the designer of an interview-coaching app. Feedback from Claude Sonnet 5.6 includes a paragraph of advice, a list of skill names and a rating limited to three choices. The list and rating pop in whole, and on the app's Amazon Bedrock deployment the paragraph does too.

Nothing is broken. With streamed JSON outputs (`output_config.format`), a long string usually comes word by word after its first 200 bytes, but certain values can arrive in one piece:

* A list of strings or numbers, like the skills
* A string whose schema uses `enum`, `const`, `format`, or `pattern`, like the rating
* Any long string on Amazon Bedrock or Claude Models on Google Cloud (Google managed), like the advice

The interface should accept a complete value in a single piece, and can animate it locally if the designer wants a steady reveal.